**Cache ordering in Claude prompt caching**

Cache ordering refers to the sequence in which the parts of a request are joined when fed into Claude: tools first, then the system prompt, then the messages. The order matters because a cache breakpoint, the `cache_control` marker on a block, caches everything up to its position. A breakpoint on the last tool therefore caches everything up to that tool. The system prompt and the messages come later in the sequence, so that breakpoint leaves them uncached.